**The Revolut X plugin in the Claude marketplace**

Revolut X is a plugin listed in the Claude marketplace and made by Revolut LTD. Its listing describes four things a user can do on Revolut X with it: check balances, view orders, analyze markets and backtest trading strategies. All of this happens through natural language in Claude, meaning that the user states a request in ordinary words in the conversation.

The listing gives the plugin the "Verified" developer tier. Anthropic defines verified plugins as those that come from developers whose identity Anthropic has verified. The label is therefore a statement about who built the plugin, and for Revolut X that developer is Revolut LTD.

The plugin works through tools, which are named operations that it makes available in Claude. The Revolut X listing names 21 of them, and six concern setup and authentication. They are `get_instructions`, `get_trading_setup`, `generate_keypair`, `configure_api_key`, `get_cli_install_command` and `check_auth_status`. Their names point to instructions, trading setup, key pair generation, API key configuration, a command for installing a CLI (command-line interface) and a check of authentication status.

Two further tools deal with a knowledge base, abbreviated "kb" in their names. One is `list_kb_articles` and the other is `search_kb`. The remaining thirteen tools in the Revolut X plugin cover market data, the user's account and orders, and strategy testing, matching the four activities that the listing advertises.